For Claude to use your Ruby code as a tool without a hand-written execution loop, the Anthropic Ruby SDK needs three things: an input class, a subclass of `Anthropic::BaseTool` that names it through `input_schema` and defines `call`, and an instance of that subclass in the `tools` array. The loop is then run by the tool runner, found under the `beta` namespace as `anthropic.beta.messages.tool_runner`, and `.each_message` hands you each message.

```ruby
anthropic = Anthropic::Client.new

class DividerInput < Anthropic::BaseModel
  required :lhs, Float
  required :rhs, Float
end

class Divider < Anthropic::BaseTool
  input_schema DividerInput

  def call(expr)
    expr.lhs / expr.rhs
  end
end

anthropic.beta.messages.tool_runner(
  model: Anthropic::Model::CLAUDE_OPUS_5_6,
  max_tokens: 1024,
  messages: [{role: "user", content: "What's 84 / 12?"}],
  tools: [Divider.new]
).each_message { |message| puts message.content }
```